Top-level `cache_control` is an optional field that requests prompt caching on every turn of a message thread, the beta server-held conversation in the Claude Messages API. Leaving it out does not change what is uploaded: later turns still carry just the new messages. Nothing gets cached in that case, however, unless you place cache breakpoints yourself. With the Python SDK thread helper:

```python
client = anthropic.Anthropic()

thread = client.beta.messages.thread(
    model="claude-opus-5-6",
    max_tokens=1024,
    cache_control={"type": "ephemeral"},
    system="You are a support agent for Acme. Keep replies short.",
)
```